# Matching a token in `anthropic_federation_rule`

The Anthropic Terraform provider, which is in public beta, includes a resource called `anthropic_federation_rule`. It is an authorization rule that binds an external OIDC (OpenID Connect) identity to Anthropic. The resource's required `match` block holds the conditions that a verified JWT (JSON Web Token) must satisfy for the rule to apply.

Four attributes can appear inside `match`, and each is individually optional: `audience` (String), `claims` (Map of String), `condition` (String) and `subject_prefix` (String). The block cannot be left without substance, however. At least one of `subject_prefix`, `claims` or `condition` is required. A wildcard-only `subject_prefix` such as `*` does not count toward that requirement, and `audience` alone is not sufficient.

The `subject_prefix` attribute looks at the verified token's `sub` claim. Despite its name, it performs an exact match unless the value ends with `*`, which turns it into a prefix match. The provider's documentation gives `repo:my-org/my-repo:ref:refs/heads/main` as an example value.

The `claims` attribute takes `{claim: value}` pairs and compares each one exactly against the token's top-level claims. Only claims whose values are strings can be matched this way, and a non-string claim has to be handled with `condition`, an expression over the claims.

The `audience` attribute is an exact match against the `aud` claim, and when `aud` is an array, any element may supply the match. Omitting `audience` does not switch the check off: the JWT's `aud` must still equal Anthropic's expected audience for the issuer. Setting the field overrides that default.